A bookkeeping app serves two audiences with one agent. Accountants want near silence while it sorts expenses, and first-time business owners want friendly commentary on each stage. The developer has been maintaining a growing list of prohibitions and is happy with neither mode.

With Claude Opus 5, a single lever moves progress updates both ways: describing in the prompt what the updates should be. For the accountants, the prompt states the cadence and shape wanted, such as a brief update only on an important finding or a change of direction, and that tunes narration down. For the newcomers, the prompt explicitly describes what updates should look like and provides examples, which tunes narration up or changes its style.

The list of prohibitions is the weaker tool. Positive examples of the desired communication style tend to be more effective on Claude Opus 5 than instructions about what not to do.